A forced tool call is a Messages API request with `tool_choice` set to `any` or to a named tool. On Claude Haiku 5.5 it skips thinking, so the tool call is the first thing in the response. When the model should reason before acting, stop forcing the call and explain in the prompt when the tool should be used:

```json
"tool_choice": { "type": "auto" }
```